An upgrade of the Claude Enterprise MCP tunnel stack keeps whatever image digests you pinned, and it has image work that comes first. If you run from a private registry, copy the new images there beforehand. If you built images for a forward proxy, build them again on the new release and pin the resulting digests, repeating only the five steps of "Add the forward proxy's CA to the images".